A finance systems engineer at a retailer wants to load two feeds into the company data warehouse: how much Claude the organization consumed and what it cost. He first guessed at a single combined call. In the Anthropic TypeScript SDK, these are two methods on the beta organization analytics resource.

For consumption, he calls `client.beta.organization.analytics.usage.list({ ...params })`, which performs GET /v1/organizations/analytics/usage and returns `BetaAnalyticsUsageItemsReportPageCursor`. For money, he calls `client.beta.organization.analytics.cost.list({ ...params })`, which performs GET /v1/organizations/analytics/cost and returns `BetaAnalyticsCostItemsReportPageCursor`. Both are page cursors (paged lists), here of usage items and cost items.

```typescript
// client: Anthropic TypeScript SDK client; params: request parameters
const usageItems = await client.beta.organization.analytics.usage.list({ ...params });
const costItems = await client.beta.organization.analytics.cost.list({ ...params });
```

The similarly named `usageReport` and `costReport` sub-resources are separate: they use the `usage_report` and `cost_report` paths and return time-bucket types.